**I'm writing a rake task that syncs our Anthropic organization's members into our staff directory. What's the Ruby way to be sure nobody gets left out?**

Iterate with `.auto_paging_each`. In the Ruby SDK, the Admin API lists members with `client.beta.organization.users.list(limit: 10)`, and `.auto_paging_each` walks the results while fetching additional pages automatically:

```ruby
client.beta.organization.users.list(limit: 10).auto_paging_each do |user|
  puts user.email
end
```

Avoid building the sync on `.data`. That attribute contains one page only, so a task that loops over it would skip every member on later pages. The Admin API manages the organization rather than sending messages, and it is available under `client.beta.organization` in SDK releases from August 26, 2026 on.